**Moving the MCP Inspector's OAuth state to another location**

To make the MCP Inspector read and write its non-secret OAuth state somewhere specific, set `MCP_INSPECTOR_OAUTH_STATE_PATH`, which is checked first. Without it, the Inspector looks for `oauth.json` inside the directory named by `MCP_STORAGE_DIR`. With neither variable set, it falls back to `~/.mcp-inspector/storage/oauth.json`. This lookup is identical in all three clients: web, CLI and TUI. Whichever path wins, the result is `oauth.json` state: an owner-only record, one key per canonicalized server URL, of public client ids, granted scope, PKCE verifiers and discovery metadata.